**What `error.details` holds for repository, plugin and credential errors**

`error.details` in a Claude Tag API (beta, Claude Enterprise only) error response can carry the values that caused the refusal:

| Field | Error codes |
|---|---|
| `repositories` | `repository_read_only`, `repository_writable` |
| `current_names` | `repository_renamed` |
| `plugin_ids` | `plugin_not_available` |
| `credential_id` | `credential_already_exists`, `credential_host_in_use` |

`credential_id` identifies the conflicting credential in the Bundle. `current_names` differs from the others because it gives the fix: when an added entry is a renamed repository's former name, substitute the name found there and send the list again.